# How to Build an MCP Server with Skills in Claude Code

These steps take a Model Context Protocol (MCP) server from nothing to a published listing, using the `mcp-server-dev` plugin in Claude Code. The plugin supplies agent skills, which are instruction sets that give a coding assistant domain knowledge for a task.

**1. Install the plugin.** Add the marketplace first, then install from it:

```bash
/plugin marketplace add anthropics/claude-plugins-official
/plugin install mcp-server-dev
```

**2. Ask for a server.** Tell the agent that you want help building an MCP server. A request in natural language triggers the entry skill, `build-mcp-server`. You can also invoke that skill directly with the agent's skill-invocation syntax.

**3. Work through the design.** As the plugin's entry point, `build-mcp-server` interrogates your use case, chooses a deployment model and a tool-design pattern, and routes the work to the plugin's specialized skills. The agent then scaffolds the server.

**4. Refine the scaffold.** Iterate on the tool descriptions and the error handling before you ship.

**5. Test.** Use MCP Inspector to exercise the server's tools, resources and prompts interactively.

**6. Connect.** Wire the server into an MCP client through local or remote configuration.

**7. Publish.** Listing the server in the MCP Registry makes it discoverable.